Work in a self-hosted sandbox is divided between two sides in Claude Managed Agents (beta). Claude stays on Anthropic's side and determines the next tool to call. On your side, a program called a worker executes the agent's bash and file tool calls on your machines and sends back each result. The worker can serve custom tools as well.